**Which type name clones a git repository in Claude Code**

To clone a git repository by its address, pick the type according to what is being fetched. For a single plugin entry, the plugin source type is `url`, with the fields `url`, `ref`, and `sha`; plugin sources have no `git` type. For the marketplace file itself, the marketplace source type is `git`, with `url`, `ref`, `path`, and `sparsePaths`. A direct link to a `marketplace.json` file is a different case, covered by the marketplace source named `url`, whose fields are `url`, `headers`, and `headersHelper` (Claude Code v2.1.238 or later for `headersHelper`).